# Self-check quiz: the Claude memory tool

The memory tool lets Claude keep files under `/memories` between conversations, with your application executing each operation. Try each question before reading its answer.

**1. A request arrives for `/tmp/cache.txt`. Does the handler serve it?**
No. Every path should start with `/memories`, and this one does not.

**2. What about `/memories/%2e%2e%2fconfig`?**
Refuse it. `%2e%2e%2f` is the URL-encoded spelling of `../`. A handler should reject `../`, `..\\` and other traversal patterns, and watch for the encoded form too.

**3. Which models can use the tool?**
All of them: the memory tool is available on every model through the Messages API. Its status is stable on the Claude API, Amazon Bedrock, Amazon Bedrock (bedrock-runtime), Claude Platform on AWS, Claude Models on Google Cloud (both Anthropic managed and Google managed) and Microsoft Foundry.

**4. True or false: the tool's zero data retention eligibility has no restrictions.**
False. The tool is eligible, but restrictions apply to Covered Models. It is also eligible for HIPAA readiness. The applicable endpoint is `/v1/messages` with the `memory` tool.

**5. Who controls retention of the memory files themselves?**
The developer does, because the files live in client-side storage.

**6. Which feature summarizes the entire conversation, and where does it run?**
Compaction. It runs on the server and triggers automatically as the conversation nears the context window limit.

**7. Which feature removes specific tool results instead?**
Context editing, which clears them on the client. Both features can be paired with the memory tool.